Priyanka manages cloud permissions for a media company that uses Claude Platform on AWS. A developer reports that Terraform prints a warning about the trace export setup, and that edits someone made to its list of covered workspaces never appear in the plan.

A missing action explains both symptoms. With the Anthropic Terraform provider on Claude Platform on AWS, Terraform needs the `ListAccountTelemetryDestinationWorkspaces` action to read the workspace list of an `anthropic_telemetry_destination`, the resource that defines where OpenTelemetry spans are exported. Without that action, Terraform warns and does not see changes to the list.

Priyanka's fix is to grant `ListAccountTelemetryDestinationWorkspaces` to the identity Terraform runs with. Once Terraform can read the list, workspaces of that account and Region that were added or removed outside Terraform show up in the plan.